Premium subscribers of a résumé-review service get a model chosen in code at the moment their conversation starts, a detail that someone added months ago. The current developer upgrades the agent's model and sees free-tier reviews switch over, while premium reviews don't.

The service runs on Claude Managed Agents (beta), where code can override the agent's model when it creates a session. The premium path does exactly that, and its override still names the old model. Updating the agent definition doesn't edit the value in that code.

The developer finds each place that creates a session with a model override and sets the new model there, along with its settings, such as `effort`, `speed` or `inference_geo`. This needs to happen before the old model's retirement date, because a request that sets a retired model in a session override returns a 400 error.